# Decision guide: can the Admin Console set this Claude Desktop on 3P key?

A managed-configuration key for Claude Desktop on 3P can be placed in an MDM profile or the local configuration file, or returned from a bootstrap server, unless a label on that key says otherwise. An Admin Console badge means that the key also works with an Admin Console deployment. Four groups of keys show how coverage varies.

**Capping token use: fully covered.** The Limits category offers `inferenceMaxTokensPerWindow` (Max tokens per window), `inferenceTokenWindowHours` (Token cap window) and `inferenceTokenWarningPercent` (Token limit warning), each with the badge.

**Governing plugins: fully covered.** The Plugins category has exactly two keys, `allowedPluginMarketplaces` (Plugin marketplaces) and `orgPluginSettings` (Organization plugin settings). Both carry the badge.

**Changing the app's appearance: mostly covered.** Seven Appearance keys work with the Admin Console:

- `endUserAttribution`
- `deploymentDisplayName`
- `disableConfigDeprecationWarnings`
- `organizationAnnouncement`
- `banner` (Organization banner)
- `sessionStatusLine` (Status line)
- `disableFeatureDiscovery` (Hide feature announcements)

A subtitle or logo is different, because `deploymentDisplaySubtitle` and `deploymentLogo` lack the badge. A plan that pairs a display name with a logo therefore includes one key with Admin Console support and one without.

**Pointing the app at a bootstrap server: not covered.** The Source category contains `bootstrapEnabled`, which turns on use of a bootstrap config, and `bootstrapUrl`, the address of that config. It also contains `bootstrapOidc` for OIDC parameters, `bootstrapHeaders` for request headers, `bootstrapHeadersHelper` for a headers helper script, and `trustBootstrapDelivery` (Trust bootstrap-delivered settings). Not one of the six has the Admin Console badge.